For the fourth time this morning, Raúl, a financial analyst, types "try again" to Claude in his team's Slack channel. Each attempt to reach the company's gateway returns the same error, which opens with the words "request blocked".

Repeating the request won't change the outcome. In Claude Tag's federated agent access, which connects Claude to a gateway, AWS role, Google Cloud identity, or authorization server, messages starting with "request blocked" arrive with HTTP 403. They mean the request was deliberately refused, so Raúl should read the rest of the reason, which says why, and stop retrying.

A 503 is the opposite case. That status is temporary, so if Claude had reported a 503, trying again later would have been reasonable.